**I'm on the Free plan. Can I use Claude Science in Claude?**

No. Claude Science needs a paid plan: Pro, Max, Ultra, Team, or Enterprise. It is in beta, and some Team and Enterprise organizations don't have it yet. To check whether it's available to you, go to claude.ai/science.

Being on Free doesn't necessarily stop you from bringing over earlier work. If you used the standalone Claude Science app with the same account, you may be able to add some of your app projects to Claude at claude.ai/move-claude-science. Adding projects is separate from using the product, so you would still need one of the paid plans to use Claude Science itself.